**Q: Go dev. Other Claude SDKs have `thread.update(...)` for message threads. What's my equivalent, and does it hit the API?**

In Go you assign the field on the helper's params directly:

```go
thread.Params.MaxTokens = ...
```

The counterparts are `thread.Update(p => p with { ... })` in C#, `thread.update(b -> ...)` in Java, and `$thread->update([...])` in PHP. In every SDK, an update sends no request, and the new value applies to all later turns of the message thread, the Claude API beta that keeps a conversation server-side. There is a limit once the thread has a response. From that point the helper refuses a turn with a changed `system` or `tools`, and the API rejects a change to any fixed field.